An analyst who has spent years on banks is assigned a fast-growing subscription software company that still loses money. He asks what the forecast should emphasize for this kind of business.

Task 2 (Financial Modeling) of the initiating-coverage skill, in Anthropic's GitHub repository anthropics/financial-services, lists special considerations for common model types, and one type is high-growth tech/SaaS. For these companies the skill says the financial model should focus on ARR (annual recurring revenue) growth and net retention, and should be modeled by product line and geography.

Three further considerations follow. The model should account for heavy R&D and S&M spend, meaning research and development and sales and marketing. It should consider the timeline of the path to profitability. It should also cover unit economics, expressed as LTV/CAC, customer lifetime value against customer acquisition cost. Those five points give him a starting agenda.